**Typical background commands in Claude Code**

Background Bash commands in Claude Code, which run asynchronously while you keep working, are commonly used for five kinds of work:

- Build tools such as webpack, vite and make
- Package managers such as npm, yarn and pnpm
- Test runners such as jest and pytest
- Development servers
- Long-running processes such as docker and terraform

While any of these executes in the background, Claude Code remains able to respond to new prompts.